**Could someone show me a plain curl command for fetching artifact metadata from Anthropic's compliance API? I'm new to this and want to test from a terminal.**

Set two shell variables first: `ARTIFACT_VERSION_ID`, holding a version ID such as `claude_artifact_version_abc123`, and `ANTHROPIC_COMPLIANCE_API_KEY`, holding your compliance API key. Then run:

```bash
curl https://api.anthropic.com/v1/compliance/apps/artifacts/$ARTIFACT_VERSION_ID \
    -H 'anthropic-version: 2026-10-21' \
    -H "Authorization: Bearer $ANTHROPIC_COMPLIANCE_API_KEY"
```

This sends a GET request to the Claude API's "Get artifact metadata" endpoint, passing the key as a Bearer token and setting `anthropic-version` to `2026-10-21`. A successful call returns a 200 response with JSON metadata for that artifact version. The artifact text is not included; the sibling `/content` endpoint returns it.